**All I ever manage after a site visit is a few lines thumbed into my phone. I assume that's too thin for the proposal-builder skill in Anthropic's Small Business plugin, and I should just write the proposal myself?**

It isn't too thin. The proposal-builder skill, part of the Small Business plugin in the GitHub repository anthropics/knowledge-work-plugins, has a reference on discovery extraction, meaning how Claude pulls job details out of whatever the owner captured. That reference covers scrappy notes directly: "Sometimes it is four lines typed on a phone." It treats those four lines as enough to start a proposal, and as better than the business owner writing the proposal from scratch. Short notes count as a normal input alongside transcripts, voice memos and photos.